A QA engineer's controller script occasionally emits a malformed message to a sandboxed test run, and it sometimes finishes writing before the tests end. He wants to know whether either event stops the tests or loosens the rules.

Neither does, in Anthropic's Sandbox Runtime (srt). On the `--control-fd` channel, which carries one JSON config per line, a line that is not a valid config is reported on stderr and dropped, and the previous config stays in force. The text of the rejected line goes to the debug log rather than the terminal, so that is where he looks for it. Blank lines are ignored silently.

End of input is not an error: the command continues under the config last applied. In the other direction, srt exits with the wrapped command and does not wait for the writer to close the descriptor.